"Retrieve Meeting Details and Subscribe to Events" is a use-case guide in the partner-built Zoom plugin for Claude, kept in the GitHub repository anthropics/knowledge-work-plugins. It includes a comparison of five Zoom integration patterns: Webhooks, WebSockets, the Meeting SDK, RTMS (Zoom's real-time media connection for bots) and the Reports API. Each pattern is rated on four things: its latency, its scope (account-level or meeting-specific), its setup complexity, and the use it is best for.